**How Claude Tag closes out an incident**

Claude Tag (public beta, currently available in Slack) makes Claude a channel member that can handle an incident through to its end. Using its access to MCP, the Model Context Protocol, Claude verifies that the affected metric is back at baseline and confirms this in the thread. It also writes the post-mortem to a version-controlled lessons file, which future investigations can read.